The trigger for a file check is a covered upload on claude.ai, so this Inference hooks beta for Claude Enterprise leaves out, or doesn't always include, content that a member doesn't upload there. The AI security server may get no request for files that Claude fetches or sends through a connector, files that Claude moves from a linked computer, or text that syncs from a connected source such as Google Drive. Files from Slack, Microsoft Teams, Discord or email and meeting content fall in the same group.